**Are project file IDs stable enough to use as database keys?**

*Designing a table of project files pulled from the Compliance API for Claude Enterprise. I'd like the attachment `id` as a permanent key.*

That won't hold for projects in the new projects experience, which you can recognize by `is_coordinated` being `true`. In those projects a file receives a new ID each time it is saved, and requests for the previous ID then return 404.

Avoid marking a row as deleted on the strength of that 404, since it doesn't mean that the file is gone. Call List project attachments again to learn the current ID:

```bash
curl --fail-with-body -sS -G \
  "https://api.anthropic.com/v1/compliance/apps/projects/{project_id}/attachments" \
  -H "x-api-key: $ANTHROPIC_COMPLIANCE_ACCESS_KEY" \
  -H "anthropic-version: 2026-10-21"
```

Then retry the download with the ID that the fresh list gives you.